**To save setup time we'd like to keep a pool of EFS workspaces and hand a freed-up one, with its user profile, to the next client. Any catch?**

A serious one. With Enterprise Frontier Safeguards (EFS) on Claude Platform, a workspace linked to a customer stays linked to that customer: you can't change the customer or remove them. If a second client's traffic runs through that workspace and user profile, their safety data goes to the first customer's bucket and key.

Never reuse either the workspace or the user profile for another customer. Onboard the next client with their own user profile, which Anthropic must approve, and create a new workspace linked to it.